**What Logs records on Claude Platform on AWS**

The **Logs** page of the Claude Console lists metadata for each request made on Claude Platform on AWS. Entries hold details such as the time, the model, the workspace, token counts, and the status. The content of the exchange is absent: neither prompts nor responses are part of a log entry. Opening the page takes the Admin role, one of the two Console roles alongside Developer.